The output from the financial services plugins in Cowork is close to what Helena's firm wants, but it uses generic terms and a different order of analysis. As head of research, she fixes each draft by hand and assumes a lasting change would need a developer.

It needs neither code nor infrastructure. The plugins are starting points made of file-based Markdown and JSON, and a firm edits those files directly to match its workflows. Helena can make three kinds of change:

- Add the firm's terminology, processes, and formatting standards to skill files.
- Swap or add MCP connectors, the links to outside data services, so they point at the firm's specific data providers.
- Adjust workflow instructions to reflect how her team does analysis.

A qualified professional should still review AI-generated financial analysis before it is used in decision-making.